Two terminals behave differently on Sipho's laptop. He builds a chess-coaching bot, and earlier he signed in to Anthropic's `ant` CLI with `--profile` to do an admin task. In one terminal his scripts now run under that admin identity. In the other, where `ANTHROPIC_API_KEY` is set, they don't.

Signing in with `--profile` makes that profile the active profile. From then on, Anthropic SDK clients and `ant` commands that don't name a profile use it. The exception is when `ANTHROPIC_API_KEY` is set, which accounts for the second terminal.

To return to his earlier setup, Sipho runs `ant profile activate` with the profile that was active before the admin sign-in. He doesn't need to remember its name, because the sign-in printed it.